**UNNEST, FLATTEN and EXPLODE**

`UNNEST`, `FLATTEN` and `EXPLODE` are the array-flattening functions named in the SQL dialect reference of the data-context-extractor skill (data plugin, Anthropic's knowledge-work-plugins repository). `UNNEST` serves BigQuery and PostgreSQL, with array support limited in Redshift. `FLATTEN` is Snowflake's, and its elements are accessed with `value`. `EXPLODE` belongs to Databricks/Spark SQL. MySQL has limited native array support, and arrays there are often stored as JSON.

```
BigQuery, PostgreSQL:  UNNEST(array_column)
Snowflake:             FLATTEN(array_column)
Databricks/Spark SQL:  EXPLODE(array_column)
```